# Questions and answers: data in the Claude monthly recap

The monthly recap is a page in the Claude apps that summarizes a person's usage. It exists on Free, Pro, Max, and Ultra plans, requires memory to be on, and is not offered on Team or Enterprise plans.

**What activity does the recap draw on?**
Claude builds it from your recent chats, your Claude Code sessions, and Cowork tasks in the cloud.

**Are chats from my phone counted along with those from my computer?**
Yes. Chats on all your devices are included.

**How can I tell which kinds of activity my own recap used?**
A line on the page states it. One example reads: "Based on your Claude chats, cloud Claude Code sessions, and cloud Cowork tasks, not sessions or tasks that run only on your computer."

**Claude read a Google Drive file in one of my chats. Is the file in my recap?**
The raw file is not. For content that comes into a chat from a connected service such as Google Drive or Gmail, the recap leaves out the original file or email. It may, however, incorporate whatever Claude wrote about that content in the chat. Asking Claude to summarize your inbox shows the split: the emails stay out, and Claude's summary goes in.

**Does turning off memory delete my recaps?**
No. It hides the recaps that are stored and does not delete them.

**How do I remove stored recaps?**
Select "Delete stored reflections" at the bottom of the Reflect page. The option is usable whether memory is on or off.